Which chat does an artifact belong to, and when was a given version of it created? The Claude Compliance API answers both questions in its artifact version metadata object, `ArtifactRetrieveResponse`. The time of creation applies to the artifact version and is a date-time formatted string stored in `created_at`. The owning chat is identified by a string stored in `claude_chat_id`.